**Feature controllers in the Zoom Meeting SDK for Windows**

Feature controllers are the objects through which the Zoom Meeting SDK for Windows exposes meeting features, and the partner-built Zoom plugin's Windows Meeting SDK skill counts 35+ of them. The areas it names are audio, video, chat, recording, participants, screen sharing, breakout rooms, webinars, Q&A, polling, whiteboard, captions and AI companion, and it indicates that there are more beyond this list.